Olumide, a finance analyst, is reconciling his firm's model usage and notices gateway requests that no employee seems to have typed. The firm runs Claude Desktop on an LLM gateway, and an administrator switched off the provider's review on some devices.

One thing that produces such traffic is Claude Code's built-in safety check for Auto mode, the mode in which Claude's actions are reviewed and risky ones blocked. Until it ends on February 16, 2027, this check works in two situations. It reviews actions on devices where the model provider's review is off, and it can take over when no verdict, meaning the provider's decision on an action, arrives. The check sends its own requests through the gateway, and the organization pays for them just as it pays for other usage. An action that gets a provider verdict needs no separate request.